While testing a warehouse inventory agent, a developer sees uneven behavior: some commands run straight away, some pause for sign-off, and one is refused. He never configured approvals on the agent, which runs in Claude Managed Agents on Amazon Bedrock (beta).

He is seeing a default permission policy, the rule that decides whether a tool call needs approval. A toolset gets a default when its `default_config` field (`defaultConfig` in Java and PHP, `DefaultConfig` in C# and Go) sets no policy. For the agent toolset of built-in tools and for MCP toolsets, the default on Amazon Bedrock is `auto`. Under `auto`, a call can run without approval, wait for it, or be denied.

Where `auto` isn't available, those toolsets default to `always_ask`, and each call waits for approval. Under either default, the inventory client needs to handle waiting calls.